**Q: If the model reads `SKILL.md` through my generic resource tool, that counts as loading the skill, right?**

Not in the host sketch of SEP-2640 (MCP Skills Extension, created 2026-04-23). That non-normative design exposes one skill-loading tool, `read_skill`, and it is the only route that activates a skill. A call to `read_resource`, the sketch's general tool for reading MCP resources, returns the content of the same `SKILL.md` URI but leaves the skill unloaded. `read_skill` requires two strings, `server` and `uri`:

```json
{
  "name": "read_skill",
  "description": "Load a skill's SKILL.md into context.",
  "inputSchema": {
    "type": "object",
    "properties": {
      "server": {
        "type": "string",
        "description": "Name of the connected MCP server"
      },
      "uri": { "type": "string", "description": "The skill's SKILL.md URI" }
    },
    "required": ["server", "uri"]
  }
}
```